**Q: A coworker told me the Claude Academy course on deploying Claude Enterprise has a quiz after every part. Is that right, and how long should I set aside?**

No, there is just one quiz. In "Deploying Claude Enterprise with confidence: The five decisions that shape your rollout", the course quiz is labeled "Quiz 1 of 1" and sits at the end rather than after each of the seven parts. Claude Academy lists it at 10 minutes. It follows the last lesson, "When a new product arrives", and the item after the quiz is the completion badge.